An Agent Skill is a reusable package for Claude that contains instructions and metadata, and optionally scripts. Claude uses a skill automatically when it is relevant to the task. Claude Platform has two kinds. Custom Skills are written by you and uploaded to your workspace. Pre-built Agent Skills come from Anthropic and cover four file types: PowerPoint, Excel, Word and PDF.